The moment a plugin marketplace's latest finished synchronization ended is reported whether that attempt succeeded or failed, so a recent timestamp alone doesn't prove success. A repository marketplace that has never been synchronized shows its creation time in the same place, and a marketplace without repository synchronization shows null. In the Claude Enterprise Plugins API, `GET /v1/organizations/plugin_marketplaces` returns this RFC 3339 value as `last_sync_ended_at`.